Four questions have to be answered before a company-specific launch review can begin: which categories to check, what blocks versus what is FYI at this company, what format the output takes, and when to route something up. In Anthropic's claude-for-legal product-legal plugin, the answers sit under `## Review framework`, `## Risk calibration`, `## Launch review process` and `## Escalation`, in that order, inside `~/.claude/plugins/config/claude-for-legal/product-legal/CLAUDE.md`. Loading that file comes before anything else in the plugin's launch-review skill, which instructs Claude to go no further while placeholders remain in it.